The Package Tracking Watcher listener, a TypeScript script in the Claude Agent SDK email agent demo, chooses its notification priority from the package status that it reads from the subject. A `status` of "delivered" gives `"high"`, and every other status gives `"normal"`. The message holds the status, the carrier when one is known, and the email subject.

```typescript
const emoji = status === "delivered" ? "📦✅" : "📦";

await context.notify(
  `${emoji} Package ${status}${carrier ? ` via ${carrier}` : ""}: ${email.subject}`,
  {
    priority: status === "delivered" ? "high" : "normal"
  }
);
```